**I posted two curly braces to the Claude user profiles endpoint and got a success. Bug?**

I expected a validation error.

**Answer:** That's intended behavior. Every field of a Claude Platform user profile is optional, so `POST /v1/user_profiles` accepts an empty JSON object as its body:

```json
{}
```

This is the smallest valid creation request. The response is a user profile with an ID that starts with `uprof_`, which you then send on requests for the end customer it represents.

Because your body set no `access_type`, the profile you created has the `application` type. That is the type for end customers who use your product, meaning the people or companies outside your business who reach Claude through it.